**Q: Long Claude Code session, the conversation got compacted, and now Claude seems to have lost the second half of my skill. Is that expected?**

It can happen. After compaction, Claude Code may retain only the beginning of a skill that was invoked earlier, so instructions further down in `SKILL.md` can drop out of the conversation.

The immediate remedy is to invoke the skill again, for example by typing `/skill-name` if it's user-invocable. That brings back its full content.

To limit the damage in future sessions, reorder the file so that your most important instructions appear near the top of `SKILL.md`, in the part that can survive compaction.